Amara's company reaches Claude three ways: directly through the Anthropic API, through Claude Platform on AWS, and through Google Cloud (Anthropic managed). She is merging three copy-pasted lookup scripts into one and wants to know which lines can be shared.

For the beta Get Environment endpoint (`GET /v1/environments/{environment_id}`), which retrieves one environment by ID, two headers are identical in the examples for all three routes:

```bash
-H 'anthropic-version: 2026-10-21' \
-H 'anthropic-beta: managed-agents-2026-04-01'
```

The first is the version header and the second is the beta header. Amara moves both into a common block. The URL and authentication stay separate: an API key as bearer token for the direct route, SigV4 signing for AWS, and a `gcloud` access token for Google Cloud.